**Other tools next to `computer_toolset_20260801`**

The computer use toolset entry, `computer_toolset_20260801`, doesn't have to stand alone in a Claude API request. Additional tools are listed beside it in the same `tools` array. That works for the bash tool and the text editor tool, and your own custom tool definitions are added the same way. One naming limit applies: none of the other tools can be called `computer`.